# Requirements for a team writing its own Access Transparency log verifier

Anthropic publishes `axt-verify`, but a team can maintain its own verifier for the Access Transparency transparency log (beta). This excerpt lists requirements on keys, signatures, repeat reads and maintenance. A checkpoint is the log's signed commitment to its entries, and a leaf is the entry for one event.

**Keys**

- R1. Compute each served key's fingerprint locally: base64-decode `public_key`, then apply SHA-256.
- R2. Discard keys with unsupported algorithms and keys whose fingerprint is not in Published key fingerprints. Read key dates from that table, and let the table, rather than the served key set, decide which keys are required.

**Signatures**

- R3. Locate a key's signature by two conditions: the line is named for our origin, and its first 4 decoded bytes equal `key_hash`. Verify what follows those bytes using `public_key`.
- R4. Refuse a newly fetched checkpoint when a required key is missing from the key set, has no signature line, or has a signature that fails.
- R5. Treat an empty list of required keys as a refusal too. This arises, for example, when no algorithm is supported.

**Repeat reads**

- R6. Compare every re-read event with its record. Index and leaf bytes must both be unchanged.
- R7. Provide a way to verify retained event copies again, because a run limited to recent events re-checks nothing older.

**Maintenance**

- R8. Implement a new leaf version's fields, and the rule for which entries to rebuild, before our log starts writing that version.
- R9. Plan on the switch being possible at any time once an `axt-verify` release that rebuilds the version is published. Any `axt-verify` installation we also run is upgraded right away.